**CellxGene as a provider of pre-trained reference models**

CellxGene (https://cellxgene.cziscience.com/) is one of the places to obtain public atlas models named in the scArches (single-cell architecture surgery) guide of the scvi-tools skill in Anthropic's bio-research plugin. According to that guide, many CellxGene datasets provide pre-trained models, and a dataset's documentation should be checked for model availability. The example workflow has three steps: download the reference dataset and model, load the model, and map the query data onto it.

```python
model = scvi.model.SCANVI.load("cellxgene_model/")
```